**Worked example: reviewing a pull request against the `coding-agent` sample checklist**

The Claude Managed Agents `coding-agent` example in Anthropic's terraform-provider-anthropic repository on GitHub comes with a three-item sample checklist for pull requests (PRs), kept in `CHECKLIST.md` under `examples/managed-agents/coding-agent/backend-conventions/`. The imagined pull request below shows how each item applies. A developer has added a sorting option to a list endpoint and wants to know whether the change meets the checklist.

**Item 1: local lint and tests.** The checklist asks that this command line be green locally:

```
pnpm lint && pnpm test
```

The developer runs it on their own machine and both parts pass, so the first item is satisfied.

**Item 2: a test tied to the change.** The wording is "New behaviour has a test that fails without the change." The existing tests pass, but none of them uses the new sorting option, so they would pass just the same if the option were removed. The item is not yet met. The developer writes a test that requests sorted results, confirms that it fails with the change taken out, and confirms that it passes with the change restored.

**Item 3: the description.** The last item reads "The PR description says why, not just what." The first draft says only "Add sort option to list endpoint", which reports what was done. The developer adds a sentence explaining that callers were sorting the results themselves after every request, which supplies the reason.

With a green local run, a test that depends on the change and a description that explains its purpose, the pull request meets all three items of the sample checklist.